**One retirement calendar for several Claude platforms?**

*Part of our stack hits the Claude API directly, and another part uses Claude Platform on AWS. Do I track two sets of end-of-life dates?*

Both are covered by Anthropic's model deprecations page. Its dates apply to the four platforms that Anthropic operates: the Claude API, Claude Platform on AWS, Claude Models on Google Cloud (Anthropic managed), and Microsoft Foundry.

An exception is possible. When one of those four has its own date for a model, the page states it together with the platform's name. Claude Opus 4.5 shows how this looks: it retires January 22, 2027, but on Microsoft Foundry the date is February 22, 2027 for Azure subscriptions that sent it requests before January 22, 2027. Partner-operated platforms, such as Amazon Bedrock, follow schedules of their own.